**Briefing: the buddy app bundle in m5-onboard**

**Context.** The cwc-makers plugin in the anthropics/claude-plugins-official repository includes m5-onboard, a skill that takes a freshly connected M5Stack ESP32 device (Cardputer, Cardputer-Adv, Core, CoreS3 or Stick) through its whole setup. After finding the device on USB, identifying its model and flashing UIFlow 2.0 firmware, the skill copies a MicroPython app bundle to `/flash/`, so the device starts up in user software. This briefing covers that bundle.

**What `buddy` means.** The orchestrator script, `onboard.py`, takes an `--apps` option. The name `buddy` is a known one and resolves to the `buddy/device/` directory, which contains four things:

- a custom launcher
- Hello
- the Claude Buddy BLE client
- Snake

Any other `--apps` value is treated as a filesystem path. The shipped apps, Claude Buddy, Snake and Hello, talk over BLE or USB.

**Updating apps later.** A device that has already been flashed does not need new firmware to receive apps. A separate script, `install_apps.py`, installs or refreshes them:

```
python3 scripts/install_apps.py --port <PORT> --src buddy
```

The value for `<PORT>` comes from the last full run, where the detection script `detect.py` printed it. Examples are `/dev/cu.usbmodem1101`, `/dev/ttyACM0` and `COM3`.

**Installing other code.** Both scripts accept something besides the buddy bundle. For `install_apps.py`, `--src` can be any path to a directory of `.py` files, and for `onboard.py`, a path can be given to `--apps` in place of the name `buddy`.